Imagine an internal MCP server at `https://docs.abc123.tunnel.anthropic.com/mcp`, reached through a Claude Enterprise MCP tunnel. You connected its connector in claude.ai, completed the OAuth sign-in, and approved access. That result covers the sign-in. You still want to know that the server's tools work through the tunnel, and the step for that is testing the MCP tunnel with a tool call.